Uninstalling only after the gateway pods are gone is the job of the `&&` in the commands below. They retire one Helm install of a Claude Enterprise MCP tunnel with the banner "This is a beta tunnel", once its replacement, `mcp-tunnel-3`, has taken over.

```bash
kubectl -n mcp-tunnel scale deployment/mcp-tunnel --replicas=0
kubectl -n mcp-tunnel wait --for=delete pod --timeout=330s \
  -l app.kubernetes.io/instance=mcp-tunnel,app.kubernetes.io/component=gateway &&
  helm uninstall mcp-tunnel -n mcp-tunnel
```

Every old install gets this treatment under its own name (`mcp-tunnel` by default), never the replacement's. The wait lasts at most 330 seconds, and a failed wait skips `helm uninstall`.